"Automatic deletion is switched off, so the archived sessions are safe," reasons a developer of a landscaping-quote generator. He rolled self-hosted Claude Managed Agents back to 0.16.x on Docker Compose, set `CMA_SANDBOX_WORKSPACE_KEEP=0` in `.env`, and now plans to upgrade again without saving anything.

His reasoning has a gap. That setting turns off idle cleanup, which deletes a session's `/workspace` files after the session has been idle for a set time. The upgrade performs its own deletion that the setting doesn't stop: it removes the volumes of sessions that were archived, deleted, or lost in a restore, even with idle cleanup off.

The volumes are still on disk until then. He should copy the ones that belong to those three kinds of sessions before he starts the upgrade. For his other sessions, upgrading returns the files to `/workspace` as they were before the rollback.